# Exercise: three timeouts, three outcomes

In Linked billing (Claude Platform OAuth, beta), your back end trades an authorization code at `auth.claude.com` for a connection ID and OAuth tokens. The code works once and expires after 5 minutes, and the tokens are returned only once. In each case below, the first exchange timed out and the back end sent the same code again. Decide the next step before reading the answer.

**Case 1.** The retry, sent 40 seconds after approval, returns tokens.

*Answer:* The first attempt never reached `auth.claude.com`, so the code was still unused. Store the connection ID and tokens as usual.

**Case 2.** The retry returns `invalid_grant`. An operator Admin opens the User profiles page in the Claude Console, and the customer's profile isn't marked **Linked**.

*Answer:* The retry changed nothing, and no connection exists. Begin again from the pushed authorization request, the request that starts the approval. The viewer's role matters here, since only members with the Admin role see the **Linked** status.

**Case 3.** The retry returns `invalid_grant`, and the Admin sees **Linked**.

*Answer:* The first attempt got through and its response was lost, taking the connection ID and OAuth tokens with it. Look at the scopes you requested. With `billing:attribution` only, send the customer to approve that scope again; the exchange gives back the same connection ID along with a new access token. With `offline_access` as well, follow the procedure for linking a customer again, because the refresh token can't be obtained a second time without unlinking.

**Follow-up.** Could the retry itself have damaged anything?

*Answer:* It couldn't. Resending the code after a timeout is safe: it either succeeds within the 5 minutes or returns `invalid_grant` with no effect.